If a profile named `admin` was first created in the `ant` CLI with some other base URL, it still holds that URL after a fresh `org:admin` sign-in. For Terraform runs that use this profile with the beta `anthropics/anthropic` provider, it should point at the Claude API's own address. The follow-up step that corrects the stored value is `ant profile set base_url https://api.anthropic.com --profile admin`, run after the login.